A public link to a Claude chat, which lets anyone holding it view a snapshot of the conversation, can be switched off at any time. There are two places to do it: the chat's "Share" menu, by setting it to Private, or Settings > Privacy under Shared chats. The link stops working immediately. The effect is limited to the link on claude.ai, so copies, screenshots, or archives that someone else already made are not removed. Public links exist on Free, Pro, Max, and Ultra plans.